A developer at a construction-scheduling software company had an owner lock Claude's Slack settings so that only her scripts would change them. A week later she sees that a colleague added a repository to Claude's access by hand, and she suspects the lock is broken.

The lock she is using is Claude Tag read-only mode, and it is working as designed. This organization setting stops most manual changes in claude.ai and Slack, but it has exceptions. One concerns Claude Tag Bundles, which give Claude access to things such as repositories. People cannot attach or detach a Bundle while the mode is on, yet they can still edit what a Bundle holds.

She can have her scripts, which call the Claude Tag API (beta, Claude Enterprise organizations only), compare each Bundle's contents with what they set. That check catches some of these edits.